Two chat system prompt sentences from the Claude Opus 5.5 prompting guide, known as the "treat that answer as done" lines, instruct a model to regard a previous answer as finished and to spend its thinking on the newest message. Anthropic tried them on Claude Fable 5.2 at `high` effort. Thinking on follow-up questions went down, and the model became far less likely to call out errors in its earlier answers. Omit the lines wherever continued re-examination matters. In other cases, first test whether Claude Fable 5.2 still reports its own mistakes.